Claude Models on Google Cloud (Google managed) lists a single API for Anthropic SDK OpenTelemetry tracing, the Messages API, available with all models. Its counterpart, Claude Models on Google Cloud (Anthropic managed), lists two: the Messages API and Managed Agents, both available with all models. The names differ only in the words in parentheses, so read that part closely when you check whether the SDK's spans cover Managed Agents requests.